"Automate the tedium" is the second principle in "The Claude Code guide for startups" (August 20, 2026). It states that agents own the mechanical 80% of the lifecycle so engineers spend their time on the cases that need judgment. The guide found two patterns among the startups it interviewed: AI was integrated more tightly across their SDLC (software development lifecycle) stages than at other companies, and they had more purpose-built agents designed to take recurring tasks end-to-end.